At month's end, the manager of a small cleaning company has a folder of pay slips and a list of clients to bill, and she does not want to enter each one by hand. Qonto's operator agent, a Claude-powered agent in the Qonto banking app, was built for this volume. According to Anthropic's case study, it routes each request to a specialized agent scoped to that task, which handles it end to end. For payroll, a customer drags 15 or 20 pay slips into Qonto, and the agent prepares them all in what Qonto calls a "bulk transfer," ready for one final review before everything sends. Invoicing follows the same flow: the customer drops in a CSV file of clients, the agent drafts every invoice, and the customer confirms before sending.